**Why a Claude Academy enrollment can have a null course name**

Once a Claude Academy course is no longer offered to an organization, enrollments in it show null where the course name would be. Otherwise that spot holds the current title, in English. The field is `course_title`, and its companion `course_id` holds the course's ID, recognizable by the `acco_` prefix. Both are part of each enrollment from List Academy Enrollments in the Claude API, an endpoint for Claude Enterprise organizations without HIPAA readiness that is called with an Admin API key scoped `read:academy`.

```json
"course_id": "acco_tk9do23ky8ac",
"course_title": null
```